Stopping a subagent's report from being delivered in Claude Code's auto mode takes `permissionDecision: "deny"` from a `PreToolUse` hook, the hook that runs before a tool executes. Returning `"ask"`, which normally sends a call to the permission prompt, won't do it here. The user is never prompted, and an objection from the classifier doesn't prevent the call either. The tool with this exception is `SubagentHandback`.